Code that streams a Claude API response and wants to retry a refusal on a fallback model has to read through to the final `message_delta` event. With a fallback credit beta on the request, that last delta delivers both the credit token and the flag for continuing the refused output. Their names are `fallback_credit_token` and `fallback_has_prefill_claim`.